**The Usage and Cost pages in the Claude Console**

The Usage page and the Cost page are the two places in the Claude Console for reviewing a Workspace's usage and costs. The Usage page is at platform.claude.com/usage and shows usage. The Cost page is at platform.claude.com/cost and shows costs. A Workspace is a collaborative space within a Console organization where teams separate API resources by use case.